Rafael's writing assistant for a city newsroom already stores each editor's style preferences. His callback reads them just before a message goes out, but he doesn't know how to hand the text to the model.

In the Claude Agent SDK for Python, a `UserPromptSubmit` hook, the callback that fires each time a user message is about to be sent to the model, passes text along through its return value:

```python
return {
    "hookSpecificOutput": {
        "hookEventName": "UserPromptSubmit",
        "additionalContext": "MEMORIES FROM PREVIOUS SESSIONS:\n- [preferences] User prefers bullet points...",
    }
}
```

Rafael puts the stored preferences in the `additionalContext` string. The SDK weaves that string into the system context before the message goes out, so the preferences reach the model as if the editor had stated them in the current session, and nobody has to retype them.